Before her team starts coding, Priyanka, a technical lead, wants to write down which permissions their Zoom integration needs. She had hoped that one broad permission would cover all the app-management calls.

The Marketplace API reference in the Zoom plugin, part of Anthropic's `knowledge-work-plugins` repository, warns against assuming that. It notes that Zoom scope names, the names of the permissions a call requires, are defined per operation and frequently use granular names. Its endpoint tables give each call's method, path, summary and operation ID, but not its scopes.

The reference's instruction is to check the Zoom API Hub operation page for the exact scopes before implementation. Priyanka therefore lists each operation the team plans to call, such as `ListApps` and `getAppManifest`, and looks up the scopes on each operation's own page.